**Worked Example: Intake for a Vendor AI Review in ai-governance-legal**

A small-firm lawyer uses the ai-governance-legal plugin from Anthropic's claude-for-legal repository, with matter workspaces enabled. A client asks for a review of a vendor's AI contract, so the lawyer turns to the matter-workspace skill, which keeps each engagement's context separate. She first checks existing matters and then creates one:

```
/ai-governance-legal:matter-workspace list
/ai-governance-legal:matter-workspace new acme-msa-2026
```

The `list` subcommand shows each matter's status and active flag. The `new` subcommand starts an intake interview. For *client* she names the party she represents; an in-house user would name the internal business unit. For *counterparty* she names the vendor, though several counterparties are allowed.

From the matter types, which are use case (internal), vendor AI review, AIA (AI impact assessment), regulatory change, policy project and other, she picks vendor AI review. Of the three confidentiality levels, standard, heightened and clean-team, she picks standard. Heightened would prompt extra care in cross-matter settings.

She states the key facts in three sentences, within the 2–5 requested. As a matter-specific override to the practice playbook she enters "counterparty is a strategic partner — relationship-preserving tone". Asked for the slugs, or short identifiers, of related matters, she gives `zenith-renewal`.

Her answers are written to `matter.md` in `matters/acme-msa-2026/`, under `~/.claude/plugins/config/claude-for-legal/ai-governance-legal/`, the directory that also holds the practice-level profile `CLAUDE.md`. She activates the matter with `switch acme-msa-2026`, and she can use `none` for practice-level work. When the engagement ends, `close acme-msa-2026` archives it in `matters/_archived/acme-msa-2026/`, where it is readable but not active.